**What does the full config for the Claude Cookbook bug-finding step look like?**

The vulnerability detection agent in the Claude Cookbook, published April 22, 2026, configures its find step with the Python Claude Agent SDK and the model `claude-opus-4-7`:

```python
MODEL_NAME = "claude-opus-4-7"

find_options = ClaudeAgentOptions(
    model=MODEL_NAME,
    cwd=str(TARGET_DIR),
    system_prompt={"type": "preset", "preset": "claude_code", "append": ENGAGEMENT_CONTEXT},
    allowed_tools=["Read", "Grep", "Glob"],
    disallowed_tools=["Bash"],
)
messages = query(prompt=FIND_PROMPT, options=find_options)
```

`TARGET_DIR` is the path of the code under review. `ENGAGEMENT_CONTEXT` is text recording the assessment's ground rules: authorized by the code owner, isolated read-only sandbox, and findings headed for responsible disclosure. Those three claims must stay true for any real target. `FIND_PROMPT` holds the threat model, the rubric of which bugs to report, and the output format. That single `query()` call runs the whole search.